Checking the storefront tools that a hosted shopping agent calls in `anthropics/commerce-agents` is done through an in-memory MCP session, which connects to the server and exercises its table of read and write tools. The component under test is storefront-mcp-server, the repository's reference MCP server over a `StorefrontBackend`, and this pytest command starts the run:

```bash
pytest shopping-agent/managed-agents/storefront-mcp-server/tests
```